**Q: I can't describe the look I want for a UI. How do I prompt Claude Fable 5 for design work?**

Ask for options you can react to. The author of "A field guide to Claude Fable 5" (claude.com, July 6, 2026) finds visual design difficult to articulate and asks Claude for several design approaches to an artifact. One example prompt, for a dashboard, says: "Make me an HTML page with 4 wildly different design directions so I can react to them." Another reads: "Before wiring anything up, make a single HTML file mocking the new editor toolbar with fake data. I want to react to the layout before you touch the real app." A mock lets you judge the layout without wiring up a backend route.